The Designs commands of the QuickDesign CLI (@quickdesign/cli) manage a user's saved creatives. They list, fetch, download or archive those creatives directly from PostgREST. In the README's quickstart, the `QUICKDESIGN_SUPABASE_ANON_KEY` environment variable is exported first, and then the `design` subcommands run:

```bash
export QUICKDESIGN_SUPABASE_ANON_KEY="<your supabase anon key>"
quickdesign design list --limit 10
quickdesign design download <id> -o ./out.jpg
```